**Q: I have thousands of prompts to run through Claude, and looping over them one call at a time feels clumsy. Can I hand them all over together?**

Yes. The Claude API has the Message Batches API for this job: it processes multiple Messages API requests at once. You create a Message Batch by sending a batch of Message creation requests to a single endpoint:

```
POST /v1/messages/batches
```

In the beta version of this endpoint, the body carries a `requests` array, and each entry is one request to create a Message, with its own `custom_id` and `params`. Processing begins as soon as the batch is created, but a batch can take up to 24 hours to complete, so it suits work where you can wait for the answers.